A developer at a small publishing firm has built a question-answering tool over the company's style manuals. The tool splits each manual into small pieces and searches them, and she wants it to do a better job of finding the right passages.

Anthropic's claude-cookbooks repository on GitHub has a guide for this goal, titled "Retrieval Augmented Generation with Contextual Embeddings", in the directory `capabilities/contextual-embeddings`. Her tool uses retrieval-augmented generation (RAG), in which documents are typically split into smaller pieces, called chunks, so that they can be retrieved efficiently. The guide teaches how to improve RAG performance with contextual embeddings. The technique acts before the embedding step: relevant context is added to each chunk first, and the chunk is embedded afterward. To learn it, she opens `guide.ipynb`, the main tutorial notebook in that directory.